**I learn best from examples. Could someone paste a small, working `marketplace.json` for a Claude Code plugin marketplace with one plugin in it?**

Here's one, saved as `my-marketplace/.claude-plugin/marketplace.json`:

```json
{
  "name": "my-marketplace",
  "description": "Plugins for my team",
  "owner": {
    "name": "Your Name"
  },
  "plugins": [
    {
      "name": "my-first-plugin",
      "source": "./plugins/my-first-plugin",
      "description": "A greeting plugin to learn the basics"
    }
  ]
}
```

At the top level, `name`, `owner` and `plugins` are the required fields, and `owner` here is an object with its own `name`. The single object in `plugins` is a plugin entry, which must have `name` and `source`. That `source` path starts from `my-marketplace/`, the directory containing `.claude-plugin/`. With the plugin in place, this file passes `claude plugin validate ./my-marketplace`.